`/campaign-plan`, a skill in the Marketing plugin for Claude Cowork, generates a full campaign brief. The brief it produces has six parts: objectives, audience, messaging, channel strategy, a content calendar, and success metrics. It sits alongside `/draft-content` and `/brand-review` among the plugin's skills for content and campaign work.